**Detecting the page being disabled, and finding the control kind**

*Two quick ones on the Compliance API Activity Feed. Can a SIEM rule alert me whenever the Security posture page is switched off? And does an attestation event say whether the control is manual?*

No on both. The feed does not record each time the Security posture page is turned off or on, so don't depend on a detection rule in your security information and event management (SIEM) system to catch that. As for the control kind, an `org_security_control_attestation_updated` activity does not say whether the attestation is for an automatic, manual, or information-only control. The `control` field identifies the control, but it is an opaque string, so don't parse it to guess the kind.